`CLAUDE_CODE_STRICT_INLINE_SHELL_RM_PROMPT`, set to `1`, makes Claude Code flag more of the `-c` scripts that it can't check, including scripts that name neither `rm` nor `rmdir`. Three conditions apply. The variable requires Claude Code v2.1.299 or later. It belongs in the environment that launches Claude Code, not in a settings `env` block. It does nothing when `CLAUDE_CODE_DISABLE_INLINE_SHELL_RM_PROMPT` is `1`.

```bash
export CLAUDE_CODE_STRICT_INLINE_SHELL_RM_PROMPT=1
claude
```